**Still signed in after the import was switched off**

Oluwaseun, an administrator at a logistics company, let dispatchers copy their browser logins into Claude's browser for a trial and then turned the option off. A week later, a carrier site still opens signed in.

In the built-in browser of Claude Desktop on third-party (3P), turning off `builtinBrowserDataImportEnabled` (version 20.12914.0 or later) doesn't remove what users already imported. Those cookies stay until they expire or the user clicks **Clear browsing data** in the pane's menu. Sign-ins that would end when the other browser closes last 30 days here.

While the cookies remain, Claude can use those websites as the signed-in user, under the organization's site policy and Anthropic's site safety check. A sign-in to the company's single sign-on can come along and open its other websites too. To end the trial fully, Oluwaseun asks each dispatcher to click **Clear browsing data**.